**Write tools for personal Microsoft accounts**

Write tools come included when a personal Microsoft account is connected to Claude (Free, Pro, Max and Ultra plans), and they stay on unless you turn them off under Tool permissions. Claude can draft, send and organize email, including managing categories and moving messages to Deleted Items. It can create, update and delete calendar events and send invitations. In OneDrive it can create, update, rename, move and delete files, and deleted files go to the recycle bin. Per-user limits apply, and attachments aren't supported.